**Finding out what remains undone in an investigation**

Unfinished work shows up in three places: open checklist items, logged evidentiary gaps, and accounts that mention sources nobody has gathered yet. All three are reported after reading `sources-checklist.yaml` and the `evidentiary_gaps` list in `log.yaml`. A narrower check covers Upjohn warning documentation, looking at its checklist item and at log entries tagged as Upjohn documentation, and flagging it when incomplete. These are the coverage query and the Upjohn query of the internal-investigation skill in the employment-legal plugin of Anthropic's claude-for-legal repository.